**New to this. I saw a `billing_policy` field on the beta Messages API. Do I have to fill it in, and who pays if I skip it?**

You can skip it. `billing_policy` is an optional parameter of the beta Messages API (`POST /v1/messages`) that declares which organization is billed for a request. When it is omitted, your own organization, the one making the call, is billed as usual.

Sending the default value explicitly has the same result:

```json
{"billing_policy": {"type": "billing_policy", "bill_to": "self"}}
```

The only other `bill_to` value is `"user_profile"`, which bills the customer behind the user profile named in the `anthropic-user-profile-id` header. If you are paying for your own traffic, either leave the field out or use `"self"`.